# Code review: a Python worker that generates its own short-term key for Claude Platform on AWS

The change under review builds the beta Python client for Claude Platform on AWS once, when a long-running worker starts:

```python
from token_generator_for_aws_external_anthropic import TokenGenerator
from anthropic import AnthropicAWS

token = TokenGenerator(region="us-west-2").get_token()

client = AnthropicAWS(api_key=token, aws_region="us-west-2")
```

**The wiring is valid.** The generator returns a short-term API key, a time-limited token derived from AWS credentials. `api_key` accepts it just as it accepts a key created in the AWS Console.

**The token adds little here.** This worker both generates the token and makes the calls, so it already holds credentials for AWS Signature Version 4 (SigV4) signing. SigV4 is usually simpler in that position. Short-term keys suit a caller that runs apart from the process holding AWS credentials.

**The worker will outlive the key.** Twelve hours is both the default and the ceiling, and a shorter requested duration or an earlier expiry of the AWS credentials lowers it.

**Suggested replacement:**

```python
from anthropic import AnthropicAWS

client = AnthropicAWS(aws_region="us-west-2")
```

**Check the environment before merging.** The client tries `api_key` first, then `aws_access_key` plus `aws_secret_key`, then `aws_profile`, then `ANTHROPIC_AWS_API_KEY`, and finally the default AWS credential provider chain. The first and fourth send an `Authorization: Bearer` header, and the other three use SigV4. The replacement passes no credential argument, so it reaches the default chain only when `ANTHROPIC_AWS_API_KEY` is unset.